**The `model` option and 1M-token context (TypeScript Agent SDK)**

The `model` option is what you set to run a TypeScript Agent SDK session with a 1M-token context window. It accepts two kinds of value for this purpose. One is a model that has the window by default, such as `claude-opus-5-5`, whose sessions compact near 400K tokens by default. The other is a `[1m]` variant, for models that have one, such as `claude-opus-4-6[1m]`.

```typescript
import { query } from "@anthropic-ai/claude-agent-sdk";

for await (const message of query({
  prompt: "Hello",
  options: { model: "claude-opus-4-6[1m]" },
})) {
  console.log(message);
}
```